SEP-932, the Specification Enhancement Proposal on Model Context Protocol (MCP) governance created on 2025-07-08, named two Lead Maintainers: Justin Spahr-Summers and David Soria Parra. Lead Maintainer was the highest of the four roles that the proposal defined, with a veto over any decision. Since SEP-932 has Final status and is preserved as a historical record of the accepted design, it does not reflect later changes, and the names show who was listed at that time.